Staff at a 35-person web firm moved from administrative work into creative roles, with no reduction in team size, through a two-hour internal training on Claude. Anthropic reported on September 10, 2026 that the session had filled four times by then. It was created after the Claude SMB Tour, Anthropic's small business workshop series, stopped in Birmingham, and its author was Carrie Rollwagen, an SVP at the firm, Infomedia.